**How much input real agents read from the cache**

To benchmark an agent's caching, production figures from the direct Claude API help. Across 303,003 organization-days of agent loops with prompt caching, in the two weeks ending August 23, 2026, the best tenth of coding agents read at least 95.9% of input tokens from the cache. For support, research, data and other agents, the top-decile figure was 94.2% to 94.8%. The upper quartile stood at 91.7% and the median at 84.2%. This metric is the cache-read share.